**In one or two sentences, what does Anthropic actually commit to under Legacy ZDR?**

Under legacy zero data retention (Legacy ZDR), once the Claude API has returned its response, Anthropic does not keep your prompts or the responses stored at rest. The exception is where storage is needed to comply with law or to combat misuse.

If you repeat that summary to others, keep the exception in it, and add that the commitment applies only to eligible features. Anthropic's feature eligibility table lists which API features Legacy ZDR covers, and its zero data retention article on `privacy.claude.com` describes what is still retained under a ZDR agreement.